The Hostinger Connector, a plugin for Claude Code, works by connecting Claude to an MCP server run remotely by Hostinger. Because the server is remote, the user's own machine needs nothing installed for it. The marketplace listing spells this out: no Node.js, no npm and no local server are required to use the plugin's access to Hostinger services.